**Q: I have one enormous Excel sheet, roughly 6 million cells, and reads keep failing with Claude for M365. Is there a ceiling on how much can be pulled from a range?**

Yes. Office reads at most 5,000,000 cells from one range, and a larger read can fail. A single sheet above 5 million cells passes that limit for one Office read, so a sheet of 6 million cells is over it. A workbook with over 5 million total used cells also falls in the "use at your own risk" band for Claude for M365. Name the specific range that the task needs instead of the entire sheet, and ask for large changes one step at a time.